A maintainer of a large repository needs to find every place where an old date helper is used. He expects the search to produce pages of output, and he doesn't want it crowding the Claude Code session where he is doing the actual rewrite.

A subagent handles this kind of job. When Claude spawns a subagent via the Agent tool, that subagent gets its own fresh context window. It can do as much work as it needs to, then synthesize its results so that only the final report comes back to the parent session. The intermediate tool output stays in the subagent's context.

Anthropic's April 15, 2026 session management guide says subagents tend to work well when the user knows in advance that a chunk of work will produce a lot of intermediate output that won't be needed again. Its examples are codebase search, verification and doc writing.